**Q: Customizing the Claude Code reference dev container. Which file controls what? I need to change a mount and add a build tool.**

Those edits go in different files. In the reference container from the `anthropics/claude-code` repository, `devcontainer.json` defines the volume mounts, the `runArgs` capabilities, the VS Code extensions, and `containerEnv`, which sets environment variables for the container. Change your mount there.

The `Dockerfile` defines the base image, the development tools, and the Claude Code install, so the build tool belongs in it.

As an example of what `devcontainer.json` holds, the reference adds the `NET_ADMIN` and `NET_RAW` capabilities through `runArgs` because running a firewall inside a container requires extra permissions. The third file, `init-firewall.sh`, is that firewall script.